Worried that old conversations will vanish overnight, the developer of a serial-fiction co-writing app has been copying every exchange into her own database. Her writers often return to a story after a long break.

Her app runs on Claude Managed Agents (in beta, header `managed-agents-2026-04-01`), where each conversation is a session. Sessions are stateful resources, and their transcripts persist until the developer deletes them. A writer's pause does not remove the record of the story. It also means that abandoned drafts stay stored until the app uses the delete operation on those sessions.

Claude Managed Agents is not eligible for zero data retention (ZDR). The one exception is self-hosted Managed Agents under Legacy ZDR. Outside that exception, she should design the app on the understanding that transcripts remain stored and that removing them is her own step.